If your organization lets only the operating system's Microsoft Entra broker hold refresh tokens, keep the browser fallback in Claude Desktop on 3P disabled. A sign-in that falls back leaves the app itself holding whatever refresh token Entra ID sends. Consent is a second difference: the browser sign-in may request a scope that brokered sign-in never requests, `offline_access`, and tenants that require consent for it need that consent granted. Both points concern the `browserFallback` field for gateway and Amazon Bedrock sign-in, supported from Claude Desktop 19.28495.1.